Lucía just inherited Claude administration at a university department. She wants different behavior for one research channel than for the rest of Slack, and a colleague's notes mention per-channel switches she can't find.

Claude Tag, the Claude app in Slack, is configured by scope. A scope is a channel, a workspace, or the whole organization. Each scope has its own page under **Claude's access > Channels**, and the **Slack** page there holds the settings for the whole organization.

The label on the **Slack** page's **General** tab tells her which setup she has. If the switch reads **Respond in all channels**, the per-scope switches exist on the workspace and channel pages. If it reads **Respond in channels**, her organization has a single on-or-off switch in place of the per-scope switches and version settings. The other controls for where Claude works behave the same either way.